The target line in an analyzer subagent's prompt fixes the goal and limits for one round of hill-climbing a Claude-powered app against a fixed eval. It takes this shape:

```
This round's target is <metric> (<higher|lower> is better); <guardrail metrics> must not regress. The off-limits list is: <...>.
```

There is one target metric per round, given with its direction. Guardrail metrics are the ones that have to hold, and the off-limits list covers what the proposed change may not touch.